**Project properties for a C++/CLI wrapper**

Project Properties is the second setup step for a C++/CLI wrapper (a bridge from a native C++ SDK to C#) in the Zoom plugin's UI Integration Guide for Zoom Video SDK Windows, in Anthropic's knowledge-work-plugins repository. It turns on `/clr`, targets .NET Framework v4.8, and points the compiler and linker at the native SDK. The paths and library name below are the guide's placeholders.

```
Configuration Properties → General:
- Common Language Runtime Support: /clr
- .NET Target Framework: v4.8

C/C++ → General:
- Additional Include Directories: path\to\native\sdk\include

Linker → General:
- Additional Library Directories: path\to\native\sdk\lib

Linker → Input:
- Additional Dependencies: native_sdk.lib
```